**I've been reading about LG CNS rebuilding old Korean enterprise systems with Claude, and I'm curious about the human side. How did their customers actually react?**

Hyosup Bae, Director and Head of Build Center at LG CNS, gave his answer in Anthropic's case study of the company's Claude-powered legacy modernization work: "The most memorable customer reaction has been the realization that this is now possible." In that same account, Bae described the starting position of these customers: modernization is clearly necessary, but cost, timeline, and quality risks make it difficult to initiate. The Build Center he heads is LG CNS's 200-engineer technology delivery organization, which adopted Claude Code as its standard development approach.